Behind a hotel group's office network, a guest-review analyzer calls the Claude API with hand-written HTTP code rather than an SDK. Longer requests sometimes die partway, and the developer suspects the network is closing connections that sit quiet for too long.

Some networks do drop idle connections after a variable period. In a direct API integration like this one, setting a TCP socket keep-alive on the connection can reduce the impact of those idle timeouts on some networks. It lessens the problem rather than removing it everywhere.

Moving to the Anthropic SDK is another way to get it, because the SDK sets a socket option for TCP keep-alive itself. For requests that run long, especially over 10 minutes, the streaming Messages API or the Message Batches API is still worth considering.